An invented figure in a proposal can be carried into later proposals, because once written down it looks authoritative. Asking the business owner to fill the gap, which may take five minutes, is the better outcome in the view of Anthropic's grant-rfp-writer skill (Small Business plugin). The skill flags missing facts with gap markers, bracketed notes like `[NEEDS RAY]` that name who can answer. No placeholder may go out with the submission, so a pre-submission check runs a grep for all markers and blocks if any are still present.